`cmek_key_unreachable` is the code on a 503 error from the Messages API on Claude Platform. It appears when the key management service holding a workspace's customer-managed key (CMEK) can't be reached and requests have started failing, which can take up to an hour. You can retry requests that receive it. A CMEK is a key you hold yourself that encrypts the workspace's data, with access through Enterprise Frontier Safeguards (beta) or Enterprise Data Controls.